# Worked example: a first session in tmux with Claude Code 2.1.326

Priya is a subscriber who installed Claude Code 2.1.326, the release of November 16, 2026. She planned to build an agent, and she worked inside tmux in fullscreen mode. A colleague had given her notes written for an older version, and four of them no longer matched.

**Note 1: "Setup highlights Dark mode."** During first-run setup, the preselected theme was "Auto (match terminal)". Version 2.1.326 had made that the preselection in place of Dark mode.

**Note 2: "Add this tmux line when the notice tells you to."**

```
set -g mouse on
```

No such notice appeared. The release had removed the tmux message claiming that the mouse wheel needs this setting in fullscreen, because the wheel scrolls without it. Priya left her tmux configuration alone.

**Note 3: "Choose how to run the agent."** She invoked the `/claude-api` skill and described the agent without saying anything about hosting. As of 2.1.326, the skill built agents on Managed Agents by default. The exception is a developer who wants to host the agent loop themselves, and Priya did not.

**Note 4: "`/usage` opens with what the session cost."** She ran `/usage` and saw the plan limit bars first, with session cost after them. That order was introduced in 2.1.326 for subscribers in fullscreen mode. When she ran `/cost`, it began with cost, as it had before.